**One of my results from Claude's Message Batches API has `stop_reason: "pause_turn"` and the answer looks unfinished. Do I start that request over?**

There's no need to restart it. That stop reason means the turn did not complete: the server-side agentic loop, which runs server tools like web search, paused partway. To carry on, submit the paused assistant content in a follow-up request, following the `pause_turn` continuation pattern. The follow-up can be another batch request or a synchronous Messages API call, whichever suits you.

A different rule applies when the original request enabled Resumable Messages, a beta feature. In that case, continue the turn in a later batch and include its resumption token with the paused content.